The host apiv2.atlas-reanalytics.com is the address reached by a connector listed in the Claude marketplace under the name Fragua Data Usa. That connector is packaged together with a skill, fragua-data-usa. The pair makes up what is included in Fragua Data USA, the plugin for U.S. real estate market data from Fragua by Atlas Real Estate Analytics.